# How to run the asset-comps synthesis phase

Phase 3 of the asset-comps workflow (GitHub repository anthropics/life-sciences) is synthesis, in which research findings about a drug asset and its competitors become a written competitive map. The instructions give Claude these steps.

1. Read `waypoints/enumeration.json` and `waypoints/findings.json`.
2. Determine the organizational framework from the indication. Depending on how the disease is treated, the map is arranged by line of therapy, by patient segment or by mechanism class.
3. Write `<workdir>/waypoints/competitive_map.md`. As a guide, it stays under about 3,500 words, with the Sources list excluded from the count. A competitor or a cited figure is never dropped to meet that length.
4. Search the written file for lines that begin with a list marker: `-`, `*` or a number and a dot, each followed by a space. Lines beginning with `**`, such as "As of", are not bullets. Any bullet outside "Other programs", Gaps and Sources is rewritten as sentences or a table row, and the search is repeated until none are left. The workflow warns against skipping this check because "first drafts usually have some".
5. Update `waypoints/progress.json`, keeping whatever is already in `iteration_notes`:

```json
{
  "complete": true,
  "output_file": "competitive_map.md",
  "current_phase": "synthesis",
  "iteration_notes": "[the notes so far, with this phase's added]"
}
```

6. Send the user the report path and a one-paragraph headline. A user who asked for the map itself as the reply receives the file's text word for word instead, without reformatting and without paragraphs broken into lists.

When the user requests changes, `complete` is set back to false until those changes are written.